**Case study: sorting a mixed folder for cited answers with the Claude API**

A property manager wants Claude to answer tenants' questions and show the passage behind each answer. The Claude API citations feature does this, and it accepts three document types: plain text, PDF, and custom content. A document either travels inside the message (as base64, text, or a URL) or is uploaded through the Files API and referenced by `file_id`. The manager's folder holds six files.

*house-rules.txt* is ordinary prose, which is what the plain text type suits best. The API splits it into sentences automatically, and citations locate passages by 0-indexed character position.

*lease.pdf* was exported from a word processor and contains real text. As a PDF document, its text is extracted and chunked by sentence, and citations give page numbers starting at 1.

*old-lease-scan.pdf* is a photographed paper contract with no extractable text. Claude can't cite images, so this file can't be cited.

*meeting-transcript* has one speaker turn per line. Custom content is the best match for transcripts, lists, special formatting, and more granular citations. The API adds no chunking of its own, so one text block per turn makes each turn a citable unit, identified by a 0-indexed block index.

*fees.xlsx* is a format that the `document` block doesn't support, and the same is true of .docx. The team converts it to plain text and includes that content directly in the message content.

*contacts.csv* needs no conversion. Because .csv and .md files are plain text already, they can also be uploaded with the content type explicitly set to `text/plain`.

Five of the six files can support citations. The scan is the exception.